**What makes the judge fail an answer in the Claude Cookbook RAG eval?**

Three kinds of problem drew a failing grade in the recorded end-to-end evaluation of the July 2024 Claude Cookbook guide "Retrieval augmented generation", where Claude 3.5 Sonnet judged answers generated by Claude 3 Haiku. The judge marked a Generated Answer incorrect when it missed the key points of the reference (the Correct Answer), addressed a different topic, or gave wrong figures.

Getting the outline right was not enough. One answer named the right metric categories of accuracy, cost and speed, but claimed 92%, $0.03 and 50ms. The reference gave 89.01%, $0.0004 per request and a 1.61-second 95th percentile response time, so the answer failed.